Tool runners in Python SDK 2.16.0, TypeScript SDK 1.16.0 and Go SDK 2.17.0, and in later versions, take over the allow/ask/deny handling for custom tool calls in Claude Managed Agents (beta). That handling means reading each call's `evaluated_permission` value and acting on it before a tool runs. Environment workers in the same versions do this as well. Confirmations are the exception: for a call marked `ask`, the application itself still sends the `user.tool_confirmation` event. Older tool runners and environment workers can run denied calls.